A value that a Claude Code mod loaded at `session.start` can be stale by the time the user presses a button, since other local sessions share the mod's `$.store` and may have written to it since. Saving a number derived from that old copy would discard their changes. The fix is to fetch the key again in the callback, right before writing, with `$.store.get`, and compute the new value from the result. This is not a full guarantee, because a write from another session arriving after the `get` but before the `$.store.set` still disappears.